A theatre's stage-management assistant, built on the Claude API, has tools for lighting cues, props, rotas and ticketing, most of them rarely used. To cut input tokens, its backend removes tools from the request once a chat seems to have moved on. That edit to `tools` in mid-conversation restarts the prompt cache, as a mid-conversation edit to `system` would. On models that run the preserved-thinking check, which compares the conversation as sent, it also leaves invalid thinking blocks in the history. The form that stays valid is to declare every tool at the start of the conversation and mark the rarely used ones with `defer_loading`, so that tool search loads their definitions only when needed. This pays once schemas run past roughly 10K tokens; below that size, the search step is overhead.